**My understanding is that Claude's Quick Entry hotkey on Linux works on X11 but needs something extra on Wayland. Do I have that right?**

You do. In Claude Desktop for Linux, which is in beta, the Quick Entry global hotkey works on X11. On native Wayland it has a requirement: the desktop's GlobalShortcuts portal. Quick Entry is the desktop app feature that gives instant access to Claude from anywhere in your system. If the hotkey does nothing in a native Wayland session, check whether your desktop provides the GlobalShortcuts portal, because the hotkey depends on it there. The Linux beta supports Ubuntu and Debian on x64 and arm64.